**Briefing: how the On-Call Kit keeps its replay test from flattering itself**

Anthropic's On-Call Kit (anthropics/oncall-kit, a reference implementation that is not maintained) drafts incident playbooks from a team's history and tests them with the protocol in `eval/replay.md`. Several of the protocol's rules restrict what information reaches each stage.

*Which incidents are used?* Only holdouts: 5–10 resolved incidents that played no part in mining the playbooks. Each must be old enough to be fully resolved yet recent enough that its systems still exist, and each is listed with a link in the results file.

*Can the set avoid hard cases?* It must span the failure classes and, where history has them, include page-severity incidents. The Harmful grade (🚫) covers wrong paging decisions, so a zero-🚫 result means something only when paging was exercised. A team whose history lacks such incidents must write in the results file that the paging dimension is untested.

*What does the triage run see?* It sees the triggering alert or first message, which is what was knowable at detection time, and neither the thread nor the resolution. The `triage` skill, a markdown instruction file for that job, is invoked read-only against real connections, and the diagnosis is produced exactly as it would have posted.

*Where does grading happen?* In Claude Code it happens in a new session, opened in a fresh terminal on the same repo. In Slack it happens in a new thread and never in the one that produced the diagnosis. Both use the same three-part prompt, which opens "You are grading an on-call diagnosis you did not write," supplies the detection-time input, the diagnosis and the real outcome, asks for a ✅/⚠️/❌/🚫 grade, and tells the grader to "argue for the LOWER grade where torn."